**Two tokens now: the one I saved, and one on a newer paused response that turned up while I handled a thread error. Which do I use?**

Use the newer one. This situation arises with Resumable Messages, the beta Claude API feature (header `resumption-2026-10-08`), when a continue request on a message thread returns an `error_code` starting with `thread_` and you then receive a newer response.

Treat that response as the next response of the same turn rather than discarding it. Because it paused, its token is the one to send from that point on, in place of the token you saved. Had the newer response not paused, you would still handle it as the turn's next response.